Kwame's script measures how long employees' personal Claude accounts take to move into the company organization. It pairs beginnings and endings by email address, and it produces nonsense for anyone who tried twice.

The Compliance API provides a better key. In `GET /v1/compliance/activities`, every migration activity carries `account_migration_id`, a tagged ID such as `amig_...`. The ID on an `account_migration_started` record also appears on the `account_migration_completed` or `account_migration_failed` record that closes the migration, when one is recorded. A later retry is a new migration with its own ID, so two attempts by one person stay separate.

Kwame groups records by `account_migration_id` and handles two gaps. A start may have no closing record, and a failure may have no recorded start. His script skips the duration calculation for those groups and still lists them.